When the prompt cache on the Claude API still hits for tools and the system prompt but misses for messages from one point onward, a removed thinking block may mark that point. Both dropping and clearing a block produce this pattern, with the miss beginning at the block itself. Editing the history or changing models between requests can lead to a drop, and the rules for those two situations are known as preserved thinking.